Picking the person who will attach your organization's own encryption key, known as a customer-managed key or CMEK, starts with checking where you use Claude. If you run Claude Models on Google Cloud (Anthropic managed), that person opens the Claude Console from the Google Cloud console and must hold `roles/claude.admin`. For the usual Claude Console setup, in which a key is attached to each workspace, the required role is Organization Admin.